`ant apply .` is a pitfall when setting up Claude Managed Agents with the `ant` CLI, and so is passing any other directory. The directory is walked, and whatever in the repo resembles a resource is created along with the intended files. That includes a Claude Code plugin's `agents/*.md` and `skills/*/SKILL.md`, which the user never read. List each file instead:

```sh
ant apply agents/<name>.md environments/<name>.yaml
```